Either side of a Model Context Protocol (MCP) connection, client or server, can attach a task to a request under SEP-1686, the Tasks proposal created on 2025-10-20. Which side does so depends on the direction in which the request travels. The side that sends the request also produces the identifier that uniquely marks the task, so the receiving party does not assign it. SEP-1686 calls the sending party the requestor and the identifier the task ID. These terms come from the historical design of the experimental feature in the `2025-11-25` specification, which later protocol work may have changed.